**I like how web search answers from Claude come with citations. Is there an equivalent for a corpus that I host myself?**

Yes, the feature is called search results. It exists for RAG (Retrieval-Augmented Generation) applications, where you retrieve passages from your own documents and want the answer attributed to them. You wrap each passage in a `search_result` content block, give it a `source` and a `title`, and set `"citations": {"enabled": true}`. A supported model such as `claude-opus-5-6` then cites your content just as it would cite web search results. Every citation reports the `source` and `title` that you put on the block, so the labels your users see are the ones you chose.